**Plugin-building guidance that loads on a relevant question**

Asking a relevant question about building Claude Code plugins, such as "Create a PreToolUse hook that validates file writes", is what brings in the matching skill, since the toolkit's README says its skills load automatically in that case. The toolkit is plugin-dev (Plugin Development Toolkit), kept in the anthropics/claude-plugins-official repository on GitHub. Its license is the MIT License.